**Q: I figured any Workspace could get a user profile, so I was going to start with our default one. Are there Claude API Workspaces where that isn't allowed?**

Yes, and the default Workspace is one of them: it can't have a user profile. Choose a different Workspace.

A second restriction on `user_profile_id` in Update Workspace (`POST /v1/organizations/workspaces/{workspace_id}`) involves encryption keys. The field can't be set on a Workspace whose External Key, the customer-managed encryption key configuration referenced by `external_key_id`, isn't bound to the user profile you are attaching.

Pick carefully among the eligible Workspaces, because a user profile can't be replaced or removed once it is set, and all inference requests through that Workspace must then name it.